Hand-editing dozens of existing sandbox records one at a time is the plan at a weather-alerts service, until a teammate objects. The service runs self-hosted Claude Managed Agents on Google Kubernetes Engine (GKE) and has switched its environments from the Agent Sandbox `v1alpha1` API to `v1beta1`. Step 4 of the move stores every object as `v1beta1` by sending each one an empty merge patch, across the whole cluster:

```bash
for type in sandboxes.agents.x-k8s.io sandboxclaims.extensions.agents.x-k8s.io \
  sandboxtemplates.extensions.agents.x-k8s.io \
  sandboxwarmpools.extensions.agents.x-k8s.io; do
  kubectl get "$type" -A \
    -o jsonpath='{range .items[*]}{.metadata.namespace} {.metadata.name}{"\n"}{end}' |
    while read -r namespace name; do
      kubectl -n "$namespace" patch "$type" "$name" --type=merge -p '{}'
    done
done
```

One thing comes before the loop: if other applications on the cluster use Agent Sandbox, their objects must be migrated first. Afterwards, the team fixes any refused patch and repeats the loop until every line ends in `patched (no change)`.